# Briefing for approvers of a Modernization Brief

You have been handed `MODERNIZATION_BRIEF.md`, written by the modernize-brief command of Anthropic's code-modernization plugin. These points matter most when you review it.

**Where to start reading.** The Objective is one paragraph: from what, to what, why now. Target Architecture follows, with a Mermaid C4 Container diagram of the end state that names every service, data store and integration, then a table mapping each legacy component to its target component(s). Non-technical approvers should turn to Business Walkthroughs. There each persona flow gets a short table showing the persona, what happens in business language, the legacy modules that implement it, and the phase that replaces each. If `topology.json` had no `flows`, the 2–3 walkthroughs were derived from entry points and are marked as needing confirmation by an SME (subject-matter expert).

**How you steer.** Edit the file. An edited criterion is honored and a chat message is not. The build commands treat each phase's entry and exit criteria as binding. They may tick a box or add a note, but they never reword a criterion; any change they suggest appears on a `Proposed revision:` line for you.

**What is unsettled.** If a person reviewed business rules with `/code-modernization:modernize-review`, each rule marked `wrong` or `discuss` is listed in section 7 as an open question with the reviewer's note. The phase covering that rule's module is blocked on it.

**Expect a revision.** Phase 1 is a pilot and the brief is a hypothesis. Regenerating it after the pilot is the normal path, because, in the command's words, "Legacy systems hide their surprises in the build and the runtime, not the source."